`ANTHROPIC_WEBHOOK_SIGNING_KEY` is what the Claude PHP SDK checks a Claude Managed Agents webhook's signature against. The check happens inside the beta method `$client->beta->webhooks->unwrap()`, whose first argument is the raw request body and whose second is the request headers. It then hands back the typed event, or else throws `Anthropic\Core\Exceptions\WebhookException`.

```php
use Anthropic\Core\Exceptions\WebhookException;

try {
    $event = $client->beta->webhooks->unwrap(
        file_get_contents('php://input'),
        getallheaders(),
    );
} catch (WebhookException $e) {
    // no verified event is available
}
```